**One number from a very large CSV**

Suppose an agent built on the Claude API needs a single total from a 5,000-row payout ledger. Pasting the CSV inline takes more than 100K tokens to obtain one figure. The cheaper route is to give Claude a way to query the data: the file sits in a sandbox, Claude filters and sums it with pandas, and just the result enters the context window. Two features make this possible. The Files API handles the upload, and the code execution tool provides the sandbox where the file is mounted.